For e-discovery and review, Claude can connect to Everlaw, Relativity and Consilio; for deal rooms and transaction documents, to Box and Datasite. Legal research and case law are handled through Trellis and Midpage, document management through iManage and NetDocuments, and contract lifecycle and drafting through Docusign, Ironclad and Definely. All of these appear among the Claude connectors that Anthropic's legal industry guide names as most relevant to legal organizations.